When the server generates a secret for each webhook subscription, there is a write-back race after the subscribe call. When one secret covers a whole endpoint, someone has to register it out of band. The MCP (Model Context Protocol) Events Extension, SEP-3415 (created 2026-10-05, Final), avoids both by making the client choose the secret and send it when subscribing, one per subscription. The field cannot be left out, since the proposal marks it REQUIRED. Its name is `delivery.secret`.